**Blocking MCP servers in Claude Code is an admin-only thing, right? I just want one server blocked and the claude.ai connectors gone on my own machine.**

Neither change needs managed settings. Both keys can go in any Claude Code settings file: user (`~/.claude/settings.json`), project (`.claude/settings.json`), local (`.claude/settings.local.json`) or managed, which is what an organization deploys.

To block the server, use `deniedMcpServers`. It blocks specific MCP (Model Context Protocol) servers, identified by URL, command, or name. To drop the connectors, use `disableClaudeAiConnectors`, which turns off claude.ai connectors so that Claude Code doesn't fetch them. For a personal setup like yours, the user settings file is a valid place for both.